The `owner` field in a List Plugin Marketplaces response from the Claude API says whose plugin marketplace an item is: the organization's, or the member's whose personal marketplace it is. It is an object, and for an organization-owned marketplace it looks like this:

```json
"owner": {
  "type": "organization"
}
```

List Plugin Marketplaces belongs to the Plugins API. That API is available only to Claude Enterprise organizations, and not to Claude Platform (Claude Console) organizations or organizations with HIPAA readiness enabled.